`agent.thinking` is an event on the Amazon Bedrock session stream of Claude Managed Agents (beta). It indicates that the agent is making forward progress through extended thinking. The event is a progress signal and holds no thinking content. Its fields are `type`, a unique `id`, and `processed_at`, a date-time timestamp for when the thinking was produced.